Running a research lab's data pipeline alone, Dr. Okafor keeps meaning to tidy the repository each week and keeps running out of time. She wants the checkup to happen by itself, with a way to start it by hand when she needs one sooner.

The Claude Code Action solutions guide (`docs/solutions.md` in `anthropics/claude-code-action`) covers this under "Scheduled Repository Maintenance", intended for regular automated maintenance tasks. The workflow has two triggers:

```yaml
name: Weekly Maintenance
on:
  schedule:
    - cron: "0 0 * * 0" # Every Sunday at midnight
  workflow_dispatch: # Manual trigger option
```

The `schedule:` trigger handles the automated runs, and the cron expression `"0 0 * * 0"` means every Sunday at midnight. The `workflow_dispatch:` trigger lets her start a run manually. The expected output is a weekly maintenance report in the form of a GitHub issue.